# Reading a log: five Security posture calls

The Security posture endpoint of Claude Platform's Compliance API sits under two limits, both keyed to the parent organization: the shared limit of 600 requests per minute and a lower limit of its own. Here is an invented client log, followed by an interpretation of each line.

```text
1  status=403  key lacks the required scope
2  status=200
3  status=404  Security posture page turned off for this organization
4  status=429  refused by the endpoint's own limit
5  status=503  third occurrence for the same organization
```

**Line 1** used no quota. This endpoint evaluates scope before rate limiting. On other Compliance API endpoints, the same mistake with a valid key costs one unit.

**Line 2** passed the shared limit and then counted against the endpoint's limit too. Because nothing refused it, its `anthropic-ratelimit-requests-*` headers describe whichever of the two limits has fewer requests left. The remote session list with `order_by=updated_at` reports its headers by the same logic.

**Line 3** was charged to both limits. That holds for a 404 in any of three situations: the page has been turned off for the organization, Security posture isn't available to it, or the endpoint doesn't serve it.

**Line 4** carries headers for the limit that did the refusing, here the endpoint's own. The request had already cleared the shared limit, so one shared request is gone even though the call failed.

**Line 5** should not be treated as ordinary load. Most 502, 503, 504, and 529 responses are transient and get exponential backoff, but a Security posture 503 is a listed exception that can keep recurring for a single organization.